**Launching before the product has a website**

A company has built a Linked billing app but has no homepage to enter for it and hasn't proven any domain. Provided that client authentication is already set up, it can publish anyway if Anthropic invoices it for API usage and it doesn't buy prepaid credits. Claude Platform OAuth, a beta service, asks such an organization for neither a homepage nor domain proof at publication. The exemption comes from having invoiced billing.